When a file you meant as a Claude Code subagent gets passed over, Claude Code may have taken it for documentation kept beside your agents. That happens if the frontmatter lacks the `name` field, or if anything precedes the opening `---` so that the marker isn't on the first line. The rule covers project, user and managed `agents` directories, plus those under directories added with `--add-dir`. Put `---` on line one and include a `name` to avoid both causes.